**Showing contracted rates instead of list price in Claude Code**

When an organization has contracted rates for models, list price may not be what it pays. Claude Code can reflect the contracted figures in the output of `/cost`, in the status line, and in telemetry, so that all three use the organization's own rates in place of list price. The control for this is a managed setting called `modelPricing`, announced in Anthropic's changelog together with the `modelPicker` setting for curating the model list.